**Detecting reasoning dropped after a model switch**

A switch from Claude Fable 5.1 to an older model such as Claude Fable 5 raises no error on the Claude API, even with `prefix_mismatch_behavior` set to `"error"`; `"drop_block"` also yields 200 (behavior as of 2026-09-03). The diagnosis header won't help, because it is tied to the prefix check for edited history. To see which `thinking` blocks the new model could not read, turn on the beta header and look for one entry per block, with the reason `model_binding_mismatch`:

```
{"type": "thinking_dropped", "reason": "model_binding_mismatch", "path": ...}
```